Turning on a Claude beta feature through AWS takes either a header or a body field. An InvokeModel call on Amazon Bedrock's `bedrock-runtime` uses a request body field spelled with an underscore, `anthropic_beta`. Bedrock's `bedrock-mantle` uses the hyphenated header `anthropic-beta`. Both are limited to betas that Amazon Bedrock supports. Claude Platform on AWS also takes `anthropic-beta` headers and passes betas through, with some feature limitations.